**A free tier that loses money on every lookup**

Free users of a houseplant-care site can ask for a researched rundown of nurseries and growing conditions. The agent uses Claude Fable 5, and each free request costs more than the ads bring in. A slightly weaker answer would be acceptable.

Claude Platform lets the developer pick an effort level for each request, and `low` is the aggressive option. In Anthropic's tests of Claude Fable 5 on WideSearch, DeepWideSearch, BrowseComp and GDPval, `low` took between a third and a half off the cost per task and gave up 1 to 3 points of score.

Send free-tier traffic at `low`, after testing on real questions. The loss is not always that small: across Anthropic's measurements, lower effort cost up to 34 points depending on the task and the model.